ai-crawler-policy-matrix is a skill in SEO Toolkit & AI Visibility - Automations.app, a plugin listed in the Claude marketplace. Its listing states the purpose as "Review independent search, training and user-triggered access preferences." The inputs it calls for are the owner's published-content policy, robots.txt, provider crawler docs and verified public access.